**Which genome is proposed for fly, worm, zebrafish and Arabidopsis data**

BDGP6, WBcel235, GRCz11 and TAIR10 are the reference genomes proposed, in that order, for fruit fly (Drosophila melanogaster), C. elegans (Caenorhabditis elegans), zebrafish (Danio rerio) and Arabidopsis thaliana. A GEO study from one of these organisms receives the matching genome as an automatic suggestion. The suggestions are made by the nextflow-development skill, part of the bio-research plugin in Anthropic's knowledge-work-plugins repository.